**What governs permissions when a scheduled run starts**

Runs of a scheduled task in Claude Code Desktop fall back on the user's existing Claude Code settings if nobody changed the task's permission choice during setup. To give one task its own behavior, or to select which model it uses, look at the box where the task's instructions are typed. Its toolbar holds the two controls: the permission mode and the model.